Step 2 of the patent workflow in the `/claim-chart` skill is the claim construction check. The skill belongs to Anthropic's litigation-legal plugin, in the GitHub repository anthropics/claude-for-legal. In this step it tells Claude to flag five kinds of disputed claim terms: coined terms or terms defined in the specification; terms with prosecution history (amendments, arguments, disavowals); functional language such as "configured to", "adapted to" or "operable to"; relative terms such as "substantially" or "about"; and computer-implemented terms.